**Lists and sub-objects as Claude tool arguments**

Repeating meetings and guest lists do not fit a single flat string, and a Claude API tool need not use one. A repeat rule can be a nested object, and invitees can be an array of email strings:

```python
"attendees": {"type": "array", "items": {"type": "string", "format": "email"}},
"recurrence": {
    "type": "object",
    "properties": {
        "frequency": {"enum": ["daily", "weekly", "monthly"]},
        "count": {"type": "integer", "minimum": 1},
    },
},
```

Both stay optional because only `title` and the `date-time` strings `start` and `end` appear in `required`. These properties belong to the `input_schema` of the example tool `create_calendar_event`.